An interventionist working with third graders wants supports that start from what the children can already do. She asks how Claude is supposed to decide where a below-level student's support should begin.

The English language arts (ELA) reference in Anthropic's `k12-lesson-differentiation` skill ties this to the Learning Commons Knowledge Graph, a Claude connector that provides academic standards and the progressions beneath them. The instruction applies when the Knowledge Graph names a prerequisite standard.

In that case Claude is given two jobs. First, it identifies what reading or writing skill students already have from the prerequisite standard. Second, it builds the below-level scaffold, the set of supports for that tier, as a bridge from the prior skill to the grade-level task. The destination is still the grade-level task, since the skill has every tier address the original standard.